Deliveries to a grant-writing assistant all succeed, yet users never hear that the agent is waiting. The handler compares the incoming type with `"session.status_idle"`, a string copied from code that reads the session's live stream, and the branch never runs.

Claude Managed Agents has two separate namespaces of event names: server-sent event (SSE) types on a session's stream, and webhook `data.type` values. The names look alike but differ:

| Webhook `data.type` | SSE type |
|---|---|
| `session.status_idled` | `session.status_idle` |
| `session.outcome_evaluation_ended` | `span.outcome_evaluation_end` |

Webhook handlers must not reuse SSE constants. With the Python SDK, where `event` is the result of `client.beta.webhooks.unwrap()` and `notify_user` is the app's own function:

```python
data = event.data
match data.type:
    case "session.status_idled":
        session = client.beta.sessions.retrieve(data.session_id)
        notify_user(session)
```

The SSE name still applies when listing the session's events to read `stop_reason`.